**Design note: a per-conversation advisor budget**

*Context.* Our agent runs on the Claude Messages API with the advisor tool (`advisor_20260301`, beta, header `advisor-tool-2026-03-01`). The executor model performs the work and calls the advisor model for plans and course corrections. We want a limit on advisor use over a whole conversation.

*Counting.* The client keeps the count of advisor calls. On reaching our cap, it sends later requests without the advisor tool in `tools`. No cleanup of the message history is needed: earlier `advisor_tool_result` blocks may remain where they are.

*Risk when removing the tool.* If the client sends earlier thinking blocks back, dropping the tool can produce a 400 error. We prevent this by setting `prefix_mismatch_behavior` to `"drop_block"`.

*Caching.* The tool's `caching` option is switched on only for conversations likely to make three or more advisor calls. A conversation whose budget permits just two calls leaves it off.

*Effort.* A lower effort setting can reduce how often the executor calls the advisor, which affects how quickly the budget is used. Before fixing a level, we compare effort settings on our own models and workload, running each with the advisor and without it.

*Brevity prompt.* We may also add a user-message line asking the advisor to be brief. In Anthropic's testing such a line led the executor to consult more frequently, while overall cost still dropped because each consult was shorter. A call-count budget may therefore be reached sooner. The line gives the best cost-versus-quality balance when paired with system-prompt guidance on when the executor should call the advisor.